A developer writing an infrastructure-config agent saves only the visible text of each reply and is unsure when his loop should stop. For Claude Fable 5.1 with the Python SDK, the loop should store every assistant turn exactly as returned, thinking blocks included, since edits to history invalidate later thinking blocks. It ends when `stop_reason` is anything other than `"tool_use"`.

```python
BATCH_NUDGE = (
    "First privately list what you need next; then request every item "
    "that doesn't depend on another's result in this one response."
)

# inside the loop, after each response
messages.append({"role": "assistant", "content": response.content})
if response.stop_reason != "tool_use":
    break
# run the tools and build tool_results
messages.append({"role": "user", "content": tool_results})
messages.append(
    {"role": "system", "content": BATCH_NUDGE, "clear_at": "next_user_message"}
)
```

The user turn carries only tool results. The last entry is a turn-scoped system message, cleared once a later user message exists (beta, header `mid-conversation-system-clear-at-2026-08-21`). It nudges Claude Fable 5.1 to batch independent calls.